Sending a visitor invitation in Zoom falls under a different classic OAuth scope from updating one, deleting one or checking in a visitor. Both scopes read "Update visitor management information", so the description does not tell them apart. In the Zoom plugin for Claude (anthropics/knowledge-work-plugins), the three APIs Check in a visitor, Delete an Invitation and Update an invitation sit under `visitor_management:write`. The single scope in the Visitor Management group that lists Send an invitation is `visitor_management:write:admin`.